**Unknown `type`, `source.application`, and `source.client` values: three tolerance rules**

A content block's `type`, `source.application`, and `source.client` can each carry values that an Inference hooks AI security server has never seen. Inference hooks are available only to Claude Enterprise organizations. An unrecognized block `type` must not cause the request to be rejected. Such a block guarantees only its `type` field, although a policy may inspect whatever other fields are present. An unrecognized `source.application`, the field naming the Claude product, is not grounds for rejection either. An unrecognized `source.client`, the field naming the kind of app, should be handled as though it were `null`.